**How do tokens from my OIDC provider turn into a Claude Platform identity? Which pieces do I manage, and with what credential?**

Workload Identity Federation relies on three Admin API resources:

- A **federation issuer** (`fdis_...`) is an OIDC identity provider you register so its tokens may assert workload identity for your organization.
- A **federation rule** (`fdrl_...`) maps tokens from an issuer to service accounts and scopes.
- A **service account** (`svac_...`) is the non-human identity that federation tokens act as. Service account keys act as it too.

All three sets of endpoints demand an access token with the `org:admin` scope, sent in the `authorization: Bearer` header. A Console Admin API key, personal key or service account key isn't accepted on them.